People can silently go missing from a Claude Tag per-user spend report at a larger organization if it is built on an endpoint that caps results. In the Claude Enterprise Analytics API, `cost_report` (`/v1/organizations/analytics/cost_report`) has such a cap: anything beyond the top 100 combinations in a time bucket is left out, and the response doesn't flag the omission. The endpoint to call for spend per Slack user is the beta `/v1/organizations/analytics/cost`.